**How Claude API keys leak, and where to keep them instead**

Keys get exposed on GitHub when a developer pastes them directly into source files, which are tracked by version control along with the rest of the code. A Claude API key, issued by the Claude Console at platform.claude.com, should therefore never be written into a script as a literal value. The place for it is an environment file that stays out of the repository, and `.env.local` is the file to use for that purpose.